# Troubleshooting: An MCP SEP Slipped Out of the Release

These cases apply to Model Context Protocol proposals (SEPs) under SEP-3398 (accepted 2026-10-14). Soft freeze falls 2.5 months before a specification release and closes the Core Maintainer (CM) review window; hard freeze begins one month before release.

**The SEP was accepted but is not in the release.** Acceptance alone misses the cutoff. By soft freeze it had to be Final and merged, with specification text, applicable schema changes, changelog entry, completed reference implementation, and any conformance tests SEP-2484 requires. It stays Accepted and is tracked for a later release. Deferral by itself calls for no second acceptance vote, though a material redesign needs renewed review.

**No decision was reached.** The proposal keeps its status and goes back to the review queue. The release date does not shift for unfinished proposals.

**The vote was going well when the window closed.** Votes run all seven days, apart from shortened emergency votes under hard freeze. One that cannot conclude in the window is deferred to the next, and partial results do not count as acceptance.

**The text was edited during voting.** A material change returns the proposal for review instead of letting votes on the earlier revision accept it.

**Voting started before a freeze.** The start date gives no protection, because the rules in force at the vote's conclusion apply. Scheduled votes must conclude and pass before the applicable freeze, and an approved change still faces the freeze rules in effect at merge. After hard freeze, that means the emergency criteria and full CM voting requirements.

**The readiness date changed.** This queue date, used to order reviews, is renewed when a proposal returned for substantive revision is resubmitted. A ready proposal deferred solely for lack of agenda time retains it.